**Q: A teammate added `block_binding` under `thinking` in our Claude requests. Does that need anything switched on first?**

Yes. `thinking.block_binding` belongs to the thinking binding controls beta, so the request must carry its beta header:

```
anthropic-beta: thinking-binding-controls-2026-08-01
```

Without the header, the API returns a 400 `block_binding: Extra inputs are not permitted`.

The header is the fix only where the controls beta is offered. Anywhere else, remove `block_binding` from the request and rely on strip-and-retry. That means answering an `Invalid signature in thinking block` error by removing the named thinking block and every later one (all of them, if the history has `role: "system"` messages or two same-role messages in a row), then sending the request again.